The error dashboard for a museum's audio-guide scriptwriter shows a cluster of 400 responses since the move to Claude Sonnet 5.6. The on-call engineer wants a short checklist rather than a guess.

Two kinds of causes are worth checking for `claude-sonnet-5-6`.

The first is the request's settings. Forced tool use, prefill and sampling parameters are examples of settings that can return a 400 error. The "Request requirements" section of the migration guide covers them: https://platform.claude.com/docs/en/models/sonnet-5-6/migration-guide#request-requirements.

The second is the conversation history. If the app sends thinking blocks, the model's reasoning from previous responses, back to Claude Sonnet 5.6, then editing earlier turns can also return a 400. The "Preserved thinking" page gives the reason: https://platform.claude.com/docs/en/build-with-claude/preserved-thinking.

For each failing request, the engineer can ask whether it carried one of those settings, and whether a curator revised an earlier message in a conversation that included thinking blocks.